"Sequential workflows with dynamic routing" is one of the hybrid agent patterns in Anthropic's Building Effective AI Agents guide. It refers to linear processes that invoke different agent types based on intermediate results. As an illustration, the guide describes a customer service workflow that might start with classification. Depending on issue complexity, the workflow would then route to either a simple resolution agent or a complex multi-agent research team.